Preparing a planning briefing, Yusuf wants a picture of when his department's Claude for Government credits will hit zero. His organization manages its billing account, and on the Analytics page he notices a sudden drop in the projected line a couple of weeks ahead, far larger than a day's spending.

He is looking at the **Credit burndown** chart in the **Self-managed tiers** view. It plots the balance, with markers on the days credits were added and the days credits expired. It then projects forward at the 7-day pace, which is the average daily spend of all the account's active organizations combined over the trailing 7 days, to the date the balance is estimated to reach $0. The drop is expiry: the projection steps down on the last day the credits shown as expiring can be used, by the amount that would go unspent.